**Prompt injection risk in Claude Cowork on Team and Enterprise plans**

Cowork is the part of the Claude apps in which Claude carries out tasks for a member, either locally on the member's computer or in the cloud on Anthropic's infrastructure. For Team and Enterprise organizations whose members still see Chat and Cowork as separate options, owners need to understand why Cowork has a different risk profile before they roll it out.

Two properties give Cowork its unique risks. The first is its agentic nature: Claude takes actions, such as calling tools and opening files. The second is its internet access: Claude can open websites, either in a browser built into the desktop app or in a member's own Chrome. Prompt injection, an attack in which content that Claude reads tries to redirect what it does, is one of the risks that follow from this combination.

Anthropic has put safety measures in place for Cowork, including model training and content classifiers. These measures do not bring the risk of a prompt injection attack down to zero, so an owner should not describe Cowork to members as immune.

Because some risk remains, part of the defense rests with the people who use Cowork. Members should watch what Claude does during a task and look for suspicious actions, even though the built-in safeguards are active. Anthropic publishes a guide titled "Use Cowork safely" that owners can share with members for this purpose.